**The six steps in crm-autopilot's log-call example**

The crm-autopilot skill, part of Anthropic's small-business plugin, has a log-call worked example that handles the request "Log this call." in six steps:

1. Identify intent.
2. Gather context.
3. Resolve contact and deal.
4. Execute.
5. Approval gate.
6. Report.

In the sample scenario, the skill selects the call path, finds and confirms the calendar meeting, matches attendees and a deal in HubSpot, writes the call activity, accounts for what was announced before writing, and summarizes the result for the user.